To send Claude for M365 audit telemetry from Excel, PowerPoint, Word, and Outlook to your own OpenTelemetry collector in a Claude Enterprise organization, an organization administrator supplies a base URL, a protocol, and, if needed, authentication headers written as `key1=value1,key2=value2`. Those values go in `otlp_endpoint`, `otlp_protocol`, and `otlp_headers` respectively, and only the last is marked optional. The administrator finds them by opening the Claude admin console and following Organization settings, Data and privacy, Monitoring, and then Office Agents.